No Fable or Mythos model appears in the Azure-hosted Microsoft Foundry list for token-discounted refusal retries. That removes three Fable versions (Claude Fable 5.2, Claude Fable 5.1, Claude Fable 5) and two Mythos versions (Claude Mythos 5.2, Claude Mythos 5.1). Claude Opus 5.6 is the sixth omission, which leaves four models on Microsoft Foundry (hosted on Azure) compared with ten on Microsoft Foundry (hosted on Anthropic). These lists describe fallback credit, a beta available through the Messages API.